**Q: I keep getting interfaces from AI tools that all look alike. Does the Frontend Design plugin for Claude actually claim to fix that, or is it just about writing working code?**

It claims both. According to its Claude marketplace listing, the Frontend Design plugin lets you "generate distinctive, production-grade frontend interfaces that stand out from generic AI-generated designs." The listing says the plugin enables Claude to write polished code that makes bold aesthetic choices, uses distinctive typography and color palettes, includes high-impact animations, and adds visual details that are aware of their context. These are the listing's own descriptions of what Frontend Design does, and they address the sameness you describe as well as the quality of the code.